A customer-managed encryption key on any workspace can affect what happens after a Claude Platform on AWS organization accepts Anthropic's Business Associate Agreement (BAA) for HIPAA readiness. Normally Anthropic emails a record of the acceptance to the address given during account setup. When even one workspace has such a key, that email might not be sent. The organization then downloads the BAA from the **HIPAA compliance** card in the Claude Console after accepting.